**New key failure, or the same event again?**

Two `external_key.failed` deliveries have reached your server, and you need to know whether they're one event or two. Compare their identifiers: a repeat of the same event keeps the same event `id`. Repeats are possible in organization webhooks, the Claude API beta that sends events about your organization, so your receiver should deduplicate. You can read the identifier from the `webhook-id` header, which carries exactly the value found in the event's `id`.